**Q: I'm staring at the empty Instructions box in my Claude project and have no idea what to write. What do good ones contain?**

Good project instructions in Claude typically cover four things:

- **Context about the work:** "This project is for creating marketing content for our B2B software product."
- **Process:** "First consider a blog structure that will entice this audience, then write the draft."
- **Tone and style:** "Use a professional but conversational tone. Avoid jargon when possible."
- **Specific requirements:** "Always include a call-to-action at the end of marketing copy."

You can also specify an expertise level and a response style. Whatever you save applies to every conversation in the project, so write the directions you want followed each time.